**Q: Each failure in my API needs a machine code and a human explanation. How do I express that for Claude in Pydantic?**

Give the error its own model with two strings, `code` and `detail`, and reference a list of them from the top-level model:

```python
from pydantic import BaseModel


class APIError(BaseModel):
    code: str
    detail: str


class APIResponse(BaseModel):
    status: str
    errors: list[APIError] | None = None
```

The annotation `list[APIError] | None` lets `errors` hold either a list of error objects or `None`, and `= None` sets the default, so the field is optional. To use it with structured outputs, the Claude Platform feature that makes a response follow a JSON schema, pass `output_format=APIResponse` to `client.messages.parse` in the Anthropic Python SDK.